Pausing a scheduled deployment in Claude Managed Agents (beta) blocks new scheduled runs while still permitting manual runs. Archiving the deployment goes further and ends the schedule permanently. On Claude Models on Google Cloud (Anthropic managed), one of these two actions is required, because revoking Google Cloud access does not stop the deployment. Neither action touches sessions that are already running. Those continue until each receives a `user.interrupt` event.